**Q: I'm writing a small C# helper class around `client.Files` for our Claude integration. Which import should go at the top?**

Use the Files namespace:

```csharp
using Anthropic.Models.Files;
```

In the Anthropic C# SDK, the types for the Files API are grouped in `Anthropic.Models.Files`, and they pair with the `client.Files` path. They are separate from the message types in `Anthropic.Models.Messages`, so importing that namespace doesn't bring them in. If your helper also names `AnthropicClient`, for example as a constructor parameter, add `using Anthropic;` as well. A download, such as fetching the output of Agent Skills, goes through `client.Files.Download(fileId)`, followed by `ReadAsStream()` on the response.